**How far does workspace-level `enabled = true` reach in Claude Tag?**

*A cautious admin asks:* If I set `enabled = true` on our Claude Tag workspace in Terraform, does it hit every Slack channel, and is spending capped automatically?

*Answer:* Putting `enabled = true` in the `settings` of `anthropic_beta_claude_tag_slack_workspace` switches Claude on in each channel that has no value of its own. Channels that set their own value aren't covered by it.

Don't count on a built-in cap. Until someone saves a monthly limit in claude.ai, Claude Tag has none of its own, so review the Claude Tag spend limit before enabling Claude in a newly connected workspace. Remember too that the workspace's first apply permanently clears stored settings left out of `settings`. The Claude Tag API is a Claude Enterprise-only beta.